A recovery specialist wants to compare today's screening with last month's, and he also notices that a script in a later shell command can't find the folder he set up earlier.

The fraud-detection skill in Anthropic's anthropics/healthcare repository covers both points. Each run gets its own minute-stamped directory, so prior runs are preserved side by side:

```bash
export FRAUD_OUT_DIR="$CLAUDE_HEALTHCARE_DATA/fraud-detection/out/run-$(date +%Y%m%d-%H%M)"
mkdir -p "$FRAUD_OUT_DIR"
echo "$FRAUD_OUT_DIR"
```

Every script in the skill honors `FRAUD_OUT_DIR`. The catch is that the variable does not persist across separate Bash calls. It must be re-exported, to the same absolute path that was printed, at the top of every shell block that needs it. Last month's results remain in their own `run-` folder under `out/`.